Claude Code notifies the user when Claude edits a synced skill in the terminal. A synced skill is one that was enabled on the user's claude.ai account and carried over to a Claude Code terminal session signed in with the same account. The notice says that the change isn't saved to the claude.ai account, and it also tells the user how to save it.